On Thursday afternoon, Dev, who owns a landscaping company, has a draft of this week's pay on screen. He wants it recorded in his books now so that he can leave early, and he plans to submit it tomorrow after one last look.

Anthropic's small-business plugin has a payroll-prep skill whose Books Sync reference sets the order: "Sync after the run is submitted, never before." Syncing means posting the payroll to the ledger as a journal entry.

The proposed run and the run that actually happened differ any time the owner edited a line at the last step. If Dev corrects one crew member's hours on Friday morning, an entry built from Thursday's proposal will not reconcile to the bank. The skill therefore has Claude wait until Dev has submitted the run and only then post it.